**Q: I log a "run started" line on every `workflow_run.status_running` and I'm getting duplicates for one run. Why more than once?**

**A:** That event isn't a one-time start signal. In Claude Managed Agents (beta), `workflow_run.status_running` arrives when a workflow run begins its work and again each time the run resumes after pausing at the session's budget. The first one can come a while after `workflow_run.created`, and a run that starts idle might receive `workflow_run.status_idle` before it. The reverse gap exists too: a resume following an interrupt might not send `workflow_run.status_running` at all. Log the start on `workflow_run.created`, and use the running event just to show the run as running.